**Postmortem: a week of missing Claude API spans after installing `anthropic` Python SDK 1.x**

*Summary.* A support-bot service moved from `anthropic` 0.x to 1.x. Requests kept working, but the tracing dashboard showed no calls to the Claude API. Nothing raised an error, so nobody was paged.

*Cause.* In 1.x the SDK's HTTP layer moved from `httpx` to its maintained fork, `httpx2`. The service traced outbound requests with `HTTPXClientInstrumentor`, which patches `httpx`. Tracing and APM instrumentation of that kind stops seeing SDK traffic, and it does so silently.

*Related exposure.* The test suite used `respx` to fake API responses. Mocking that patches `httpx` has the same blind spot, so those tests needed review too.

*What would have caught it.* A literal-string search before the upgrade, covering both mocking and instrumentation:

```bash
rg -n -F -e HTTPXClientInstrumentor -e opentelemetry.instrumentation.httpx \
  -e HttpxIntegration -e respx -e pytest_httpx -e httpx_mock -e vcr \
  -e MockTransport -e "import httpx" -e "from httpx" src tests
```

`HttpxIntegration` is Sentry's integration, and `httpx_mock` belongs to `pytest_httpx`.

*What we decided not to change.* The search listed nine modules importing `httpx`. An import only marks a module that may hand `httpx` objects to the SDK. Seven of the nine call our ticketing service and never touch the SDK, so they stay as they are.

*A fix we rejected.* One engineer proposed patching the instrumentation package inside the virtualenv. Installed packages and vendored third-party code are never edited in this upgrade. For the same reason, the search leaves out virtualenvs, `.git`, build output and vendored directories.